**Where to look for a plugin's release notes**

A real-estate agency's script tries to create a listing-writer plugin, gets a server error, and later finds a plugin with that name. The developer labelled the upload with a unique build string in `release_notes` and wants to see whether the existing plugin carries it.

In the Claude Platform Plugins API, this comparison uses a version's `release_notes`. For a plugin, the version to inspect is the one named by the plugin's `latest_version_id`.

The lookup takes two reads. First get the plugin and note `latest_version_id`. Then read that version and compare its `release_notes` with the string that you sent. This comparison supplements the `created_by` check, and it is needed when the key's `api_key_id` is unknown or several runs use the same key. A `null` value means treating the plugin as not yours.